Whether Claude is on in a Slack channel, where its sessions run, what it does while a guest is present and which model it uses are each settled in Claude Tag by one rule: among the settings levels (the channel and those above it), the nearest one that sets the value wins. Those four are `enabled`, `environment_id`, `guest_policy` and `model`. Together with `instructions` and `reply_mode`, they make up the six read-only attributes of `items.settings` in `anthropic_beta_claude_tag_slack_channels`, a data source of the Anthropic Terraform provider.